A small logistics firm has an agent that operates an old desktop shipping program to print labels. It ran on Claude Haiku 4.5, and after the model ID changed to `claude-haiku-5-5`, requests fail with a 400 error.

The agent relies on computer use. Claude Haiku 4.5 offers it through the `computer_20250124` tool with the `computer-use-2025-01-24` beta header. Claude Haiku 5.5 offers it through the `computer_toolset_20260801` toolset and returns a 400 error for any request that declares `computer_20250124`.

Moving the Messages API integration takes three steps:

1. Drop the `computer-use-2025-01-24` beta header.
2. Replace the `tools` entry with the toolset, as shown below.
3. Make the remaining request and agent-loop changes, which are the same ones described for migrating from the `computer_20251124` tool.

```json
{ "tools": [{ "type": "computer_toolset_20260801" }] }
```